**Guarding against pregnancy during a trial**

Before the first dose, any woman of childbearing potential (WOCBP) needs a negative pregnancy test within a stated number of hours, and the protocol says whether it is a serum or urine test. Contraception is split by sex into two entries. For WOCBP, Claude defines the group, lists acceptable effective methods and gives the period covered during the study and the months after it. For males, effective contraception is required if the partner is a WOCBP, again for a stated duration. These three inclusion criteria are specified in the clinical-trial-protocol skill of Anthropic's GitHub repository anthropics/healthcare.